Panorama's educational platform for K-12 schools has three Claude-powered capabilities besides Solara, its purpose-built generative AI tool. Anthropic's case study lists them as follows. Dynamic data summaries generate personalized insights from multiple educational data sources. Pattern recognition identifies trends and connections across datasets to develop targeted interventions. Strategic recommendations give AI-driven guidance to educators who are developing personalized support plans.